**Safe to try the `/respond` route on a real case?**

*I'm wiring up a review tool on Claude Platform on AWS and wanted to test my submit button against an open Safety Case, just to see the call go through. Anything I should know first?*

Expect the case to close. Safety Cases come from the API your team uses to review messages flagged by automated safety monitoring, and responding to one closes it. The call is:

```text
POST /v1/compliance/review/cases/{id}/respond
```

Its IAM action is `RespondToAccountComplianceReviewCase`, granted with `Resource: "*"` because it is account-scoped. If your tool should only display cases during development, leave that action out of its role. Among managed policies, only `AnthropicFullAccess` includes it.